Five volunteers who organise a neighbourhood food drive share one busy iMessage thread. Tomás, who keeps the schedule on his Mac, would like Claude to be available in that thread, but he dreads an assistant that answers every joke, photo and "on my way."

The iMessage plugin for Claude Code, which bridges Claude Code to iMessage on macOS, supports group chats. It handles them with configurable mention patterns, which define what counts as addressing Claude, so that Claude only responds when addressed. The volunteers can keep chatting among themselves, and Claude replies when a message matches the mention pattern that Tomás has configured. Deciding who may message the assistant in the first place is the job of the plugin's `/imessage:access` command, which manages pairing, allowlists and policy.